While preparing a timeline for an employment matter, a company's litigation counsel learns that very few events were found for one manager's files. She needs to know what she can do next.

The `/chronology` skill in Anthropic's litigation-legal plugin tells Claude to report how many events were returned for the period or custodian, say that "Coverage appears thin," and offer four options:

1. Point it at additional sources (Bates, folder, mailbox).
2. Try a different MCP connector, if one is configured.
3. Search the web for public-record events in that window. Results are tagged `[web search — verify]` and should be checked against a primary source before anyone relies on them.
4. Stop and note the gap.

She picks one, because the skill leaves to the lawyer the decision about accepting lower-confidence sources.